Freelancer Ingrid asks Claude to check how her client's booking app lays out on a folding phone. Before starting, Claude asks whether it may copy some guidance from Xcode into a folder of hers. She juggles six client projects and wonders how far a yes would reach.

This question can come up in Claude Code Desktop before a layout check on an iPhone Duo in the iOS Simulator pane (public beta, macOS). Claude may ask whether to export Xcode's agent skills to her personal skills folder. These skills come with Xcode to guide coding agents, and one of them covers getting an app's layout ready for the iPhone Duo, which matches her task.

The export reaches beyond the booking app. Once the skills sit in her personal skills folder, Claude Code loads them in her other projects as well.